# Change board minutes: five requests for the customer-owned bucket

The bucket under review holds customer-owned storage for Enterprise Frontier Safeguards (beta) on Google Cloud Storage. A Terraform file from the Claude Console created the bucket, its encryption key, custom roles, and grants to Anthropic's accounts. Altering what that file created can lose data or end Anthropic's access, and the board judged each request against that risk.

**Request 1: trim storage by adding a lifecycle rule that deletes objects and turning versioning off.** Declined on both counts. The file's own rules, roles, grants and labels also stay exactly as they are.

**Request 2: apply the company's standard bucket settings.** Declined. The template turns on soft delete, a retention policy, object retention, a default hold and Requester Pays, and none of these may be enabled on this bucket.

**Request 3: point the bucket at a new default key and destroy the old key's versions.** Declined. The default key must not change. Disabling or destroying the key or its versions, or removing the key's grant to Cloud Storage, would leave objects unreadable.

**Request 4: tidy the Terraform.** Declined. The proposal removed `prevent_destroy` from the file and ran `terraform taint` on a grant. Using `terraform apply -replace=...` on a grant is ruled out as well.

**Request 5: upload the team's response files.** Approved, with a condition on location. The folder named after the Anthropic organization ID is otherwise closed to changing, moving, deleting or adding objects. Response files are the exception, and they go under `review-responses/` inside that folder.